**Catching bugs before a merge with many reviewer agents**

A developer who wants a branch or pull request searched for bugs before merging can have Claude Code hand that work to a fleet of reviewer agents. The agents run in a cloud sandbox, as a cloud session on Anthropic's infrastructure, where they look for bugs and verify them. This deep review is called ultrareview, and typing `/code-review ultra` starts it. Because it is in research preview, feedback may lead to changes in how it works, what it costs and who can use it.